**Adding a guard script for Bash on a Linux SSH machine**

To have a script such as `/opt/claude-hooks/scripts/guard.sh` act as a blocking hook in Claude Desktop SSH sessions, register it as a `PreToolUse` hook with the `Bash` matcher in the Linux remote machine's Claude Code managed settings. A machine with existing managed settings needs just the `hooks` block added. One with none gets the whole object, including `"parentSettingsBehavior": "merge"`, which keeps limits from Desktop's own policies in effect. The file is `/etc/claude-code/managed-settings.json`:

```json
{
  "parentSettingsBehavior": "merge",
  "hooks": {
    "PreToolUse": [
      {
        "matcher": "Bash",
        "hooks": [
          { "type": "command", "command": "/opt/claude-hooks/scripts/guard.sh" }
        ]
      }
    ]
  }
}
```